**Q: Skill frontmatter comes from strangers on GitHub. How much does legal-builder-hub trust what they put in the freshness fields?**

It trusts only values that match strict accepted shapes. The legal-builder-hub plugin, in Anthropic's claude-for-legal repository, treats a skill's frontmatter fields as data written by an external publisher, not as instructions. Each freshness field (`last_verified`, `freshness_window`, `freshness_category` and `verified_against`) has a defined shape. For instance, `last_verified` must be a `YYYY-MM-DD` date, and `freshness_category` must be one of `regulatory`, `procedural`, `stylistic` or `stable`.

A value that falls outside its shape is ignored. The hub substitutes `unknown` for it and surfaces the problem as a finding at install.